**`jwt_token.substr(0, 30)` as a JWT check**

`jwt_token.substr(0, 30)` produces a preview of the first 30 characters of the JWT (JSON Web Token) that an app uses to authenticate with the Zoom Windows Meeting SDK. The Zoom plugin's authentication guide suggests printing this preview together with the token's length as the first troubleshooting step. In the guide's sample expected output, the token starts with `eyJ`.

```cpp
std::cout << "JWT length: " << jwt_token.length() << std::endl;
std::cout << "JWT preview: " << jwt_token.substr(0, 30) << "..." << std::endl;
```